Waiting until a conversation has overflowed the model's context window is too late to have it summarized by the Claude API. The messages to be summarized travel in a request of their own, and they have to fit within the window. An application should therefore trigger the summary while the history is still under that size. This timing requirement belongs to on-demand compaction, the beta feature invoked with `"compaction": {"type": "summarize"}` and the `compact-2026-09-04` header.